**Timeline: from Claude Code on the web to cloud sessions**

**October 20, 2025: research preview.** Anthropic announced Claude Code on the web, which lets developers hand coding tasks to Claude from the browser. The release was a beta, described as a research preview, and it was open to users on the Pro and Max plans.

**October 20, 2025: the iOS preview.** The same research preview brought Claude Code to Anthropic's iOS app, so that developers could explore coding with Claude while on the go. Anthropic described the mobile version as an early preview and said it hoped to refine the experience quickly using feedback from users.

**October 20, 2025: usage terms at launch.** Anthropic stated in the announcement that cloud-based sessions share rate limits with all other Claude Code usage. Rate limits are the caps on how much of the service can be used, so work done in the cloud counted against the same limits as any other use of Claude Code.

**September 23, 2026: new name and general availability.** An update added to the announcement recorded two changes. The feature previously known as Claude Code on the web was now called cloud sessions, and it had become generally available. The update listed who could use it:

- Pro users
- Max users
- Ultra users
- Team users
- Enterprise users who have premium seats or Chat + Claude Code seats

Pro and Max appear at both dates. Ultra, Team and the two kinds of Enterprise seat appear only in the September 2026 update. Enterprise is the one plan for which that update attaches a seat condition.